# Reach of other keys in a gateway `cli` or `code` block

The `cli` or `code` block of a Claude apps gateway policy can hold more than the model allowlist, disabled tools, and egress allowlist. Its remaining keys, including hooks, `env`, and scoped permission rules like `Bash(npm *)`, are delivered to clients that sign in through `/login`. When placed under `code`, they additionally apply to the Claude Desktop Code tab's session, provided the conditions for the Code tab hold. Cowork and Chat sessions do not receive them.